A restaurant group's reservation service crashes whenever a booking call arrives with the party size missing or in the wrong type. Its developer, Omar, has wrapped the handler in retry loops that re-ask Claude until the arguments fit.

The Claude beta Messages API has a setting aimed at this problem. A custom tool accepts an optional boolean called `strict`, and when it is `true` it guarantees schema validation on tool names and inputs. The schema for the inputs is the tool's `input_schema`, the JSON schema that defines the shape of the input the tool accepts.

```json
{
  "name": "book_table",
  "input_schema": {
    "type": "object",
    "properties": {"party_size": {"type": "integer"}},
    "required": ["party_size"]
  },
  "strict": true
}
```

Omar declares `party_size` as a required integer and adds `"strict": true` to the `book_table` definition.